**How much can my mod draw above Claude Code's question dialog? I'd been working to a 12-row plain-text limit everywhere.**

That limit now depends on where the mod is shown. Claude Code 2.1.301 (October 15, 2026) let a mod's tree drawn above the question dialog hold Markdown and up to 48 rows in VS Code and in the desktop and mobile apps.

The terminal did not change: it keeps 12 plain rows. If your mod's users work in both kinds of place, plan for the difference, since Markdown and the 48-row allowance apply to VS Code, desktop and mobile and not to the terminal.